**`view`: reading files and directories with the Claude text editor tool**

`view` is the command of the text editor tool (`str_replace_based_edit_tool`, Claude Messages API) that lets Claude examine content. Pointed at a file, it reads either the whole file or a range of lines. Pointed at a directory, it lists what the directory contains. Its parameters are `command`, which must be `view`; `path`, the file or directory; and `view_range`, an optional pair of line numbers. The two `input` objects below target a file and a directory.

```json
{"command": "view", "path": "primes.py"}
```

```json
{"command": "view", "path": "src/"}
```